**Time-config gaps in Claude for Manufacturing: what actually stops?**

The skill that would produce a wrong answer stops, and onboarding does not. The time-configuration reference of the plugin's `onboarding` skill draws this distinction in two sentences: "Onboarding does not stop. The skill that would produce a wrong answer does." Setup therefore carries on past missing timezone or shift information. As an example, take a data source with bare timestamps and no declared timezone. Onboarding finishes with that gap open, and the refusal comes later, when a skill is asked to correlate that source with other data and is told to report the alignment gap instead.